When an artifact is offered by invitation to someone outside the organization, the record lands in the artifact owner's organization. That is true of the initial invite, the acceptance, a later withdrawal and a change of access level. The Claude Compliance API feed at `GET /v1/compliance/activities` names these four events, in that order, `claude_artifact_invite_created`, `claude_artifact_invite_accepted`, `claude_artifact_invite_revoked` and `claude_artifact_invite_role_updated`.